# Stopping Claude Code from ignoring what Claude Desktop passes it

When Claude Desktop launches Claude Code, it hands over settings of its own, called parent settings; other apps can do the same. Claude Code may disregard them on a machine whose managed settings come from an admin source. This matters for machines connected to a Claude apps gateway where Claude Desktop is the only thing in use, so those machines have to opt in by setting `parentSettingsBehavior` to `"merge"`.